**`CLAUDE_CODE_DISABLE_NONESSENTIAL_TRAFFIC` and plugin dependencies**

While `CLAUDE_CODE_DISABLE_NONESSENTIAL_TRAFFIC` is set, a Claude Code plugin update installs no dependencies. After the `still unresolved` list of unmet dependencies, Claude Code prints `Dependencies are not installed while non-essential traffic is turned off.` To finish the job, install each listed dependency yourself from the shell:

```shell
claude plugin install <dep>@<marketplace>
```